**Why deleted details can come back**

A detail from a deleted memory note can reappear in Claude Desktop on third-party (3P) because an older session still holds what Claude read before the deletion, and re-enabling memory lets Claude write it down once more. On versions below 20.24353.0, the turn in progress may also add a note before it finishes. Below 19.9903.0, continuing one of those older sessions can produce new notes as well. These are the limits of the **Reset memory** option under **Settings > Your Claude**.